**Decision Guide: Choosing a Guideline File in the internal-comms Skill**

The internal-comms skill in Anthropic's anthropics/skills GitHub repository keeps its writing instructions in four guideline files inside an `examples/` directory. These questions trace how the skill directs Claude from a request to the right file.

**Is the request for an internal communication?** Claude is told to use the skill whenever it is asked to write one. Incident reports, project updates, leadership updates, status reports, FAQ responses, company newsletters and 3P updates are the kinds that the skill names.

**Does one of the three specific files fit?**

| The request is for | File to load |
|---|---|
| A 3P (Progress/Plans/Problems) team update | `examples/3p-updates.md` |
| A company-wide newsletter | `examples/company-newsletter.md` |
| Answers to frequently asked questions | `examples/faq-answers.md` |

**Is it something else?** The fourth file, `examples/general-comms.md`, is for anything that doesn't explicitly match one of those three. Only three of the seven named kinds have a file dedicated to them. Status reports, leadership updates, project updates and incident reports fall within the skill's scope but have no file named for them.

**Does the type match no existing guideline?** The skill gives a separate instruction for this case: "If the communication type doesn't match any existing guideline, ask for clarification or more context about the desired format." Claude is therefore directed to put a question to the user about the format they want.